Self-hosted sandbox workers are the processes you deploy to claim work for Claude Managed Agents sessions and get their tool calls executed. The feature is in beta, and its beta header is `managed-agents-2026-04-01`. It is offered on two platforms, the Claude API and Claude Platform on AWS, and carries beta status on each of them.